**Four misconceptions about keeping Claude consistent through prompts**

*"Naming a persona once is enough."* A role-based application built on Claude, such as an enterprise chatbot, holds a steady character only with deliberate prompting. The work starts in the system prompt, which defines Claude's role and personality and gives consistent responses a foundation to rest on.

*"A short character description leaves Claude more room to perform."* Anthropic's advice for role prompting points the other way. A setup that spells out the personality, the background, and any particular traits or quirks helps Claude emulate the character and generalize its traits. "You are a ship's cook" offers little to generalize from, while a paragraph on the cook's years at sea, dry humor and habit of measuring everything in ladles offers a good deal more.

*"Training Claude on scenarios means changing the model."* The word is figurative here. A developer writes common scenarios into the prompt, each with the response expected for it, and that list prepares Claude to meet varied situations without breaking character. All of it happens in prompt text.

*"A system prompt and a scenario list are alternatives."* They do different jobs toward one goal. The system prompt settles who Claude is, meaning its role and personality. The list of scenarios and expected responses shows what that character does when a given situation comes up.

A related mistake is to treat every inconsistency as a character problem. When the trouble is a complex task running through a scaled workflow, the matching technique is prompt chaining: the task is divided into smaller, consistent subtasks and each prompt is given just one of them, which reduces inconsistency errors.